**`inference_geo`**

`inference_geo` is an optional string (or null) in the `params` of each request submitted to the Claude API beta Create a Message Batch endpoint, `POST /v1/messages/batches`. It specifies the geographic region where inference processing for that request takes place. Leaving it unspecified makes the request fall back to the workspace's `default_inference_geo` setting.